**Q: Am I right that in /math-proof:siege a commit query can't just point to an earlier result, and the judge has to spell out the route in the query itself?**

Yes. The SELECT BRIEF in the math-proof plugin's siege skill requires each commit query (`DIR/r3_q1.md`, `DIR/r3_q2.md`, and so on, in the run directory DIR) to contain the route's actual content rather than a reference to it. The reason is what the engine, the worker answering the query, gets to see: nothing but the query file followed by the problem statement. A pointer to some earlier answer file would give it nothing to work from. The problem statement is the one thing the judge leaves out. The brief says not to copy it into any query, and the engine receives it after the query file.